**Decision guide: built-in tool or a tool of your own?**

A developer who wants Claude to work with a shell or with files through the Claude API has two kinds of tool to choose from. A user-defined tool carries a name, a description and a JSON Schema written by the developer. An Anthropic-defined tool such as bash or the text editor has its input schema built into the model.

*Choose the built-in bash tool* when Claude should issue shell commands in the format Anthropic defined. In Python, TypeScript, Ruby and cURL the whole declaration is one plain object:

```json
{"type": "bash_20250124", "name": "bash"}
```

*Choose the built-in text editor* for viewing and editing files:

```json
{"type": "text_editor_20250728", "name": "str_replace_based_edit_tool"}
```

*Choose a user-defined tool* when the inputs must have a shape you design. The schema of the two built-in tools cannot be modified, and an `input_schema` must not be passed for them, so extra or renamed fields call for a separate tool. Give that tool its own descriptive name. Calling it `"bash"` borrows nothing from Anthropic's tool: the result is an ordinary user-defined tool without the built-in behavior, which comes only from the type `bash_20250124`.

One thing does not shift with the built-in choice: who does the work. Bash and the text editor are client-executed. Claude answers with a `tool_use` block describing the action, your code carries it out locally, and your next request contains a `tool_result`. Since the API is stateless, the shell session or filesystem that persists from one turn to the next is kept by your application. Whatever Claude puts in those blocks, whether a command or a path, is untrusted model output and has to be checked before it runs.